A Claude Tag Bundle holds Plugins, and those Plugins load in the sessions that can use the Bundle. A Bundle is identified by a string starting with `capp_`. Its Plugins can be looked up through the Claude API's beta Get Bundle Plugins endpoint, `GET /v1/organizations/claude_tag/bundles/{bundle_id}/plugins`, whose `plugin_ids` array names each Plugin that loads in those sessions by way of that Bundle.